Priya is writing her first script to pull daily Claude usage for each employee, and she wants to know what to send and what shape comes back before she writes the parser.

The Claude API's beta List User Activity endpoint, `GET /v1/organizations/analytics/users`, fits this job. It is available to organizations on a Claude Enterprise plan and requires an API key with the `read:analytics` scope. The endpoint accepts an `anthropic-version` header, which is a string and is optional. The response holds a `data` array whose items are `BetaAnalyticsUserActivity` rows, so Priya's parser loops over `data`.

```bash
curl https://api.anthropic.com/v1/organizations/analytics/users \
    -H 'anthropic-version: 2026-10-21' \
    -H "Authorization: Bearer $ANTHROPIC_API_KEY"
```

To read further pages, she passes the response's `next_page` cursor as the `page` query parameter until `next_page` is null.